**`timeout_seconds` is a request that the application enforces**

`timeout_seconds` appears in the `input` of a `wait` call when Claude wants to cap that one wait, and Claude can leave it out. The Claude Messages API takes no action on the value. An application using async tools compares it with `max_wait_seconds` from the wait tool's entry in `tools` and holds the call no longer than the smaller number. When only one is set, that one is the limit. When neither is set, nothing limits the hold, so the application should consider adding a limit of its own.